Ramp, a financial operations platform, used Claude Code, Anthropic's AI coding assistant, to implement more than 1 million lines of AI-suggested code in 30 days. The figure comes from Anthropic's customer story on Ramp, which lists it among the headline results of the adoption as "1+ million lines of AI-suggested code implemented in just 30 days."